**ID prefixes in a Get Messages Usage Report response**

Get Messages Usage Report (`GET /v1/organizations/usage_report/messages`) can return four ID fields on each result item. A sample response shows a distinct prefix on each:

```json
"account_id": "user_01WxYzAbCdEfGhJkMnPqRsTu",
"api_key_id": "apikey_01BcDeFgHjKmNpQrStUvWxYz",
"service_account_id": "svac_01Hk3R9TWxq7CfQak00OiVw4",
"workspace_id": "wrkspc_01AbCdEfGhJkLmNpQrStUvWx"
```

The prefixes are `user_` for the user account, `apikey_` for the API key, `svac_` for the service account and `wrkspc_` for the workspace. The endpoint is part of the Claude API's legacy Usage and Cost API; new integrations should use `GET /v1/organizations/analytics/usage`.